**Q: I wrote `disabled_features` as an extension attribute on a test user and Claude for M365 ignored it. Bug?**

That is expected with Anthropic's Microsoft Entra application, the default sign-in. It passes only eight connection keys for the LLM gateway, Bedrock direct, and Vertex AI direct paths. Every other key, including `disabled_features` (which turns off individual add-in features) and the Foundry direct keys such as `azure_resource_name`, has two delivery routes.

For one organization-wide value, put the key in the manifest, where `disabled_features` is a comma-separated parameter. To vary a key per user, return it from a bootstrap endpoint, a service that supplies per-user configuration to the add-in, where `disabled_features` is a JSON array. Run `/claude-for-msft-365-install:bootstrap` to build such an endpoint.